A consultant arrives at a regional grocery chain with two weeks to explain how checkout records become the figures in the monthly sales report. Nobody on staff has written the path down.

Anthropic's Data Analyst plugin includes the `/explore-data` skill, which lays out five steps for mapping lineage and dependencies in an unfamiliar data environment:

1. Start with the "output" tables, the ones that reports or dashboards consume.
2. Trace upstream to the tables that feed into them.
3. Identify the raw, staging and mart layers.
4. Map the transformation chain from raw data to analytical tables.
5. Note where data is enriched, filtered or aggregated.

Applied to the grocery chain, the work begins at the tables behind the sales report and moves back toward the raw checkout data. It finishes with notes on each point where records are enriched, filtered or aggregated along the way.